**Access bundles and scopes in Claude Tag**

An access bundle is a named set of connections, repository grants, domains, plugins, and instructions for Claude Tag, the Claude participant in Slack. A bundle attaches to a scope, and there are three scopes. The Slack page is the organization-wide root that every channel gets. A workspace scope covers everything Claude Tag does in that paired workspace. A single channel scope covers just that one room.